Once a litigation hold notice goes out, what is left to do? Priya, a litigation support paralegal, has lost track of such chores before and wants them written down next to the draft itself.

She prepares the notice with `/legal-response hold`, using the skill in Anthropic's Legal Productivity Plugin that generates replies from configured templates. Its output format ends with a "Follow-Up Actions" section, placed after the Escalation Check and written as a numbered list:

```
### Follow-Up Actions
1. [Post-send actions]
2. [Calendar reminders to set]
3. [Tracking or logging requirements]
```

The bracketed placeholders mark three kinds of work: steps to take after sending, reminders to put on the calendar, and whatever tracking or logging is required. Priya gets her task list in the same output as the notice. A qualified legal professional should still review the generated text before it is sent.